A logistics company's platform team wants to run its shipment-tracking agents on a server that it operates itself. An engineer opens the setup instructions in the browser and finds that the team's organization has no access to them.

The product that fits is self-hosted Claude Managed Agents, in which you run the Managed Agents server yourself. Access is granted on request, and the request goes through your Anthropic account team, so the engineer's next step is to contact that team.

One check is worth making first. If the engineer belongs to a Claude Console organization that already has access, no new request is needed. The engineer signs in to the Claude Console at https://platform.claude.com, switches to that organization, and then reloads the documentation page for self-hosted Claude Managed Agents.